**Q: I wrote a linter in Node and bundled it with my Claude Code plugin. How do I get a slash command to run it and have Claude look at the results?**

The command-development reference in the plugin-dev plugin has a pattern for executing plugin scripts. Set `allowed-tools: Bash(node:*)` in the command's YAML frontmatter, run the script with the !` bash execution syntax, and finish with an instruction for Claude:

```markdown
---
description: Run custom linter from plugin
allowed-tools: Bash(node:*)
---

Lint results: !`node ${CLAUDE_PLUGIN_ROOT}/bin/lint.js $1`

Review the linting output and suggest fixes.
```

`${CLAUDE_PLUGIN_ROOT}` resolves to the plugin directory's absolute path, so it locates `bin/lint.js`, and `$1` passes the command's first positional argument to the script.